Four concerns can be handled with a single paste into a coding agent's system prompt: the timing of advisor calls, the weight given to advice, consults on design, architecture, and risk questions that involve no file, and a mandatory consult ahead of the first write, edit, or state-changing bash call. Anthropic packages all four for Claude Haiku 4.5 executors as the Haiku coding block for the beta advisor tool. Workloads heavy in lookup or retrieval lose accuracy with it.